Corporate, agency and securitized products are the three categories of bond trades reported to FINRA TRACE that a Claude user can query through a plugin in the Claude marketplace. A user may ask about real-time trades or look back at historical ones. The plugin that provides this access is ICE Data Services, whose stated focus is U.S. fixed income trade and reference data.